**Getting started documentation as a source for a test request**

Anthropic's Getting started documentation includes an example that developers can refer to when they make a test request to the Claude API. It is useful in the second step of a connectivity check, where the developer uses an API key created in their Claude Console account to send a request and afterward verifies that the request was successful.